**I always heard prompt caching is the big win on the Claude API, yet my estimate came out tiny. Did I get something wrong?**

Possibly nothing. Only input that is both shared across requests and byte-stable can form a cached prefix, meaning the identical opening portion that later requests reuse. Content unique to each request never caches. Two kinds of workload therefore have little left to gain: one whose input is mostly per-request payload (a different customer email every call, for example), and one that is already well cached. Look at what your requests are made of. If the repeated, unchanging part is a small share of your input, or is already being read from cache, a small ceiling is the honest figure to report.